A litigation support specialist is writing a new helper agent and a new skill, and he is unsure which header fields each file needs. His summary text also runs to several lines, and he fears it will fail the checks.

The `anthropics/claude-for-legal` repository sets these requirements for frontmatter, the metadata block at the top of a Markdown file:

| File | Required fields |
|---|---|
| `agents/*.md` | `name` and `description` |
| `skills/<name>/SKILL.md` | `description` |
| `commands/*.md` | `description` |

His agent file therefore needs both `name` and `description`, while his skill needs only `description`. The long summary is not a problem. Multi-line descriptions in the repository use `>` block scalars, and `claude plugin validate`, the schema validation command, parses them correctly.